Seeing a thinking count of just 15 tokens in the logs, a developer of a bike-shop inventory advisor wonders whether the logging is broken. The request ran at the lowest setting for how hard Claude works.

A number that small has precedent. Effort is the Claude Platform setting for how many tokens Claude spends on a response, and Anthropic's example sweep recorded thinking tokens at each level. Across three runs of one prompt on Claude Opus 5.5, the ranges were 14–16 at `low`, 77–97 at `medium`, 19–116 at `high`, 234–275 at `xhigh` and 2,958–6,427 at `max`.

Those figures describe one prompt on one model; other prompts and models give other counts. To establish a baseline for the inventory advisor, the developer sends real requests at each supported level with `output_config={"effort": ...}` in the Claude Messages API and records `response.usage.output_tokens_details.thinking_tokens`, allowing for missing details.